**What instructions does Claude Opus 5.6 follow in the Claude apps?**

A developer who has chatted with Claude Opus 5.6 on claude.ai or in one of the Claude apps may be curious about the standing instructions the model has there. Those instructions are its system prompt for these products, and the text is available to read. It is posted on Claude Platform at https://platform.claude.com/docs/en/release-notes/system-prompts/claude-opus-5-6, under the system prompts release notes.